**Code review: a concurrency reviewer for a Claude Managed Agents team**

The pull request added this specialist, meant to be spawned by a coordinator agent in a multiagent session (Managed Agents beta, Python SDK):

```python
reviewer = client.beta.agents.create(
    name="Concurrency reviewer",
    description="Reviews code.",
    model="claude-sonnet-5-6",
    system="Find bugs.",
    tools=[{"type": "agent_toolset_20260401",
            "default_config": {"enabled": True, "permission_policy": {"type": "auto"}}}],
)
```

**The description gives the coordinator too little.** It should state the job, the inputs and the output. Suggested text: "Read-only reviewer for race conditions, deadlocks, lost updates, and retry/idempotency bugs. Give it the changed file paths and the invariants that must hold; it reports findings with file:line evidence. Spawn several on the same change for independent reviews."

**The system prompt has no boundary or format.** Limit the agent to the files it is handed. Require every finding to include file:line, the interleaving that triggers the problem and a proposed fix, with a plain statement when nothing turned up.

**The toolset is not read-only.** Invert it so that tools are disabled by default and only reading is allowed:

```python
tools=[{"type": "agent_toolset_20260401",
        "default_config": {"enabled": False, "permission_policy": {"type": "auto"}},
        "configs": [{"name": n, "enabled": True} for n in ("read", "glob", "grep")]}]
```

**The model is fine.** Models are chosen per agent, so this reviewer can stay on `claude-sonnet-5-6`, as can the team's test writer, while the lead runs on `claude-opus-5-6`.